Three parts of an outreach email are the first to be removed when it runs past its word limit: the opener, the paragraph of credentials, and the summary at the close. They are judged not to earn their space, and Claude is told to cut material instead of tightening the wording. This guidance on overlong drafts comes from the Slop Test, the review file in the outreach-composer skill of Anthropic's small-business plugin.